**Catching obvious issues before code leaves the machine**

A developer who wants obvious problems caught before anything leaves their machine can get a review of local, unpushed changes from Claude. The review shows up as inline comments in the desktop app's diff view, the display of what changed in the code, where Claude flags bugs, offers suggestions and notes potential issues. Acting on the feedback can be handed back to Claude by asking it to address those comments. In Claude Code on desktop, the control that starts this is the "Review code" button, announced by Anthropic on February 20, 2026.